`output-300k-2026-03-24` is a beta header for the Message Batches API that allows up to 300k output tokens. The supported models are Claude Opus 5.5, Claude Opus 5, Claude Sonnet 5.5, Claude Sonnet 5, Claude Haiku 5.5, Claude Opus 4.8, Claude Opus 4.7, Claude Opus 4.6 and Claude Sonnet 4.6. Claude Fable 5 does not appear in that list, and its published max output is 128K tokens, the synchronous Messages API limit.